Responders lose time during an attack when they must first work out what a compromised system is and what it can reach. Anthropic's Michael Moore wants those answers recorded in advance for servers, workstations, network devices and operational technology (OT): each asset's identity, owner, function, data and connections, for anything an attacker might target, enter through or use for lateral movement. He suggests OT teams begin with asset inventory guidance from CISA and its partners. His article "Seven security projects for defenders to start now" calls the result an evergreen estate map.